**Q: We pinned Claude Fable 5.2 last quarter. It's a 5-series model, so it follows the newest structured outputs rules, right?**

No. For structured outputs (Claude output constrained by a JSON schema you supply), the dividing line is version 5.5, not the major number. Any Claude model whose version number is 5.5 or lower belongs to the earlier group, and Claude Fable 5.2 falls inside it. So does Claude Haiku 5.5, which sits exactly at the cutoff. Claude Mythos Preview is in the group as well.

Expect differences from later models in four areas: what responses look like, which schema rules apply, the complexity limits on a request, and how schemas are cached. Check your model's version against 5.5 before you apply advice written for later models.